**Briefing: what gaps look like on the claude-for-manufacturing Quality Register**

The Quality Register dashboard in the claude-for-manufacturing plugin (repository anthropics/claude-plugins-official) is rebuilt from one row per NCR. Under the quality register record contract, the skills `ncr-writeup` and `root-cause-capa` never write a field they do not yet know, so rows often contain nulls. The contract fixes the wording the page uses for each gap.

**No owner.** When `owner` is null, the page shows *unassigned*, and the reader never supplies a name.

**No investigation.** The investigation fields (`eight_d_step`, `leading_cause`, `supplier_caused`, `effectiveness_check_due`) come from the 8D that `root-cause-capa` drafts. While they are null, the page says *not yet investigated*.

**No deadline.** A null `due_date` is displayed as *no due date*. Such a row is never counted as overdue, and it is never counted as on time either.

**No computable notification window.** The escape clock is the NCR's `notification_deadline`. If parts reached a customer and no window could be computed, `escape_clock_unknown` is true. The page then sorts the row at the top, together with the rows that have escape clocks, and labels it *window unknown*.

**No verdict on an earlier fix.** `previous_fix_held` is null when there is no prior record or no searchable history. The page consults `recurrence` to choose between *no prior fix on record* and *history not searchable*. In neither case is the null taken to mean that a fix held.